Designers at Marek's studio use Macs and the accountants use Windows PCs. The studio's own script fetches Google access tokens, but it lives at a different path on each system, and Marek wants one central setting to cover both.

The Enterprise Admin Console handles this when Claude Desktop on 3P uses Claude Models on Google Cloud (Anthropic managed). On the **Connection** page, Marek sets **Credential kind** to **Helper script**, meaning an executable on each device that prints a Google access token. He enters the script's absolute path and puts the Windows path in **Helper script (Windows)**.

The other methods have their own conditions. For gcloud sign-in, **GCP credentials file path** must be empty. For a distributed credentials file, the path entered in that field must exist on every device. In each case, the fields match what was used in the earlier in-app test.